To learn whether a greenhouse climate-planning agent sought a second opinion, its developer searches the reply text for phrases like "after consulting". The guesswork is unnecessary, because the call shows up as a structured block.

Under the advisor tool (beta on the Messages API, header `advisor-tool-2026-03-01`), a fast executor model consults a stronger advisor model that Anthropic runs server-side. The call appears in the response content as a `server_tool_use` block whose name is `advisor`, distinct from the `tool_use` blocks for the application's own tools. In Python:

```python
advisor_called = False  # set once, before the loop

# after each response inside the loop
advisor_called = advisor_called or any(
    block.type == "server_tool_use" and block.name == "advisor"
    for block in response.content
)
```

The `or` carries the flag across turns, so a call made earlier still counts when a later response has none. The loop reads this flag to decide whether to send the executor a reminder to call the advisor.